# How to Show Local and Remote Video in React with the Zoom Video SDK for Web

The Zoom plugin's Video SDK Web reference gives a React pattern built from two `useEffect` hooks: one for the local user's camera and one for everyone else. It assumes a joined `client`, its media `stream`, and a `containerRef` pointing at the element that holds video.

**Step 1: attach your own video.** This effect depends on `[isVideoOn, stream, currentUserId]` and acts only when all three are set. It requests 360p and appends the returned element.

```typescript
useEffect(() => {
  if (isVideoOn && stream && currentUserId) {
    const attach = async () => {
      const element = await stream.attachVideo(currentUserId, VideoQuality.Video_360P);
      containerRef.current?.appendChild(element);
    };
    attach();
  }
}, [isVideoOn, stream, currentUserId]);
```

**Step 2: follow other participants.** A separate effect, with dependencies `[client, stream]`, subscribes to `peer-video-state-change`, the event that reports another participant's video state through the payload fields `action` and `userId`. The handler attaches on `'Start'` and detaches for any other action (the SDK sends `'Stop'` when a camera is turned off). The effect returns a cleanup function that removes the listener with `client.off`.

```typescript
useEffect(() => {
  if (!client) return;
  const handleVideoChange = async (payload) => {
    const { action, userId } = payload;
    if (action === 'Start') {
      const element = await stream.attachVideo(userId, VideoQuality.Video_360P);
      // Append to appropriate container
    } else {
      await stream.detachVideo(userId);
    }
  };
  client.on('peer-video-state-change', handleVideoChange);
  return () => client.off('peer-video-state-change', handleVideoChange);
}, [client, stream]);
```

**Step 3: remove detached elements from the page.** The value that `detachVideo()` resolves to may be one element or an array of them, so removal code tests for both shapes:

```javascript
const elements = await stream.detachVideo(userId);
if (Array.isArray(elements)) {
  elements.forEach(e => e.remove());
} else {
  elements.remove();
}
```